`--refresh` is the mode of the legal-hold skill, in Anthropic's litigation-legal plugin (claude-for-legal repository), that drafts a periodic reaffirmation of an existing hold. It applies when `next_refresh < today` in the matter log, or when the user invokes it manually. The cadence defaults to 6 months and can be adjusted per matter. Its three inputs are scope changes since the last refresh (new topics surfaced in discovery, new custodians, new systems), custodians to add or remove, and re-confirmation language.